**Typing up whiteboard photos by hand**

After each tabletop breach exercise, a verified security consultancy has a junior engineer transcribe photos of the whiteboard so that their debrief generator has text to work with. The transcripts are then chopped into small pieces, along with the chat logs, for fear of overflowing the model.

Claude Mythos 5 accepts images as well as text, so the photos can go into the request as they are. Its context window, the amount it can take in at once, is 1M tokens, which leaves room for the logs beside the pictures.

Two limits shape the result. Output from Claude Mythos 5 is text only, so the debrief comes back as writing and not as a redrawn diagram. A single response can run to 128K tokens on the synchronous Messages API. The model ID is `claude-mythos-5`, available only to organizations verified through Anthropic's programs.